**Troubleshooting: PHP errors from `MessageParam` after moving to Claude API version `2026-10-21`**

In the Claude PHP SDK release that uses API version `2026-10-21`, `MessageParam` is a union with one class for each role: `UserMessageParam`, `AssistantMessageParam`, and `SystemMessageParam`, all in `Anthropic\Messages`. Code written for the old single class fails in the ways listed here.

**`UnhandledMatchError` from `MessageParam::with()`.** The call passes positional arguments in the old order, with content first and role second. `role` now comes first. PHPStan gives no warning for this mistake, so it shows up only when the line runs. The same mistake produces a `TypeError` instead when `content` is a list or `role` is an enum case. Swap the two arguments.

**`TypeError` on a parameter or return type.** Nothing is an instance of `MessageParam` any longer, so a signature that names it rejects every message object. For the same reason, `instanceof MessageParam` evaluates to false. List the three classes:

```php
// Before
function send(MessageParam $message): void {}

// After
function send(UserMessageParam|AssistantMessageParam|SystemMessageParam $message): void {}
```

**"Call to undefined method".** Both `MessageParam::fromArray()` and `(new MessageParam())->withContent()` throw this error. Make the call on the class for the role, such as `UserMessageParam`, which fills in `role` on its own.

**`TypeError` from `withRole()`.** The method now accepts only the string, and a `Role` enum case is rejected. When the goal is a message with a different role, construct the class for that role.

**A new PHPStan report on a message array.** An array whose `'role'` holds a `Role` case continues to work at run time, but PHPStan flags it. Writing the string, such as `'user'`, clears the report.